A principal investigator reviews a postdoc's cell trajectory plots and worries that the arrows reflect noise and differences between sequencing batches more than biology. She asks whether a different method exists. The veloVI reference in the scvi-tools skill of Anthropic's bio-research plugin (`rna_velocity_velovi.md` in the knowledge-work-plugins repository) addresses that question for RNA velocity, the estimate of a cell's future state from unspliced and spliced RNA.

According to that reference, the traditional methods velocyto and scVelo have three limitations. They assume a steady-state or dynamical model, they are sensitive to noise, and they don't handle batch effects. The reference says veloVI, a deep learning approach, addresses these limitations with probabilistic modeling, better uncertainty quantification and integration with the scVI framework. Her concerns about noise and batches match two of the three limitations it lists for the older tools.